Before each pipeline review, a revenue analyst named Joon gathers material from three sales and marketing tools and pastes it into a channel for Claude to summarize. The company uses HubSpot, Salesforce and Gong, and he asks his admin whether Claude could reach them directly.

All three fall under the go-to-market category in Claude Tag, and each has a connection guide: Connect HubSpot, Connect Salesforce and Connect Gong. The admin follows one guide per service to create a dedicated identity for Claude, fill in the connect form with its credential, and set **Allowed websites**, the URL that Claude may reach.

Joon offers his own logins to speed things up, but the admin should decline. Anyone in a channel where a connector applies can use it through Claude, so the account should be a dedicated one, and the admin should check where the connector applies before adding it.